**We layer an egress file on our Compose stack and renamed the project. What should I export first?** *About to enable the Files API on self-hosted Claude Managed Agents.*

Two variables, both in the terminal where you run Compose commands. When a stack uses extra Compose files, `COMPOSE_FILE` must name all of them, and that includes the base `docker-compose.yml` and any `docker-compose.override.yml`, not just the extras:

```bash
export COMPOSE_FILE=docker-compose.yml:docker-compose.egress.yml
```

If you also have an override file, add it to that list. For the renamed project, export your custom name as `COMPOSE_PROJECT_NAME`. Set both before the restart commands that turn on the Files API, which is in preview on self-hosted servers.